Lena, a front-end developer, is wary of tools that hide their workings. A colleague suggests having Claude build a brainstorming app for the team, and her first question is whether she could open it up and change it herself.

With Claude-powered artifacts, which are apps built in the Claude app that interact with Claude through an API, she could. Anthropic's July 25, 2025 announcement says: "Claude writes real code that orchestrates complex AI functionality. You can see it, modify it, and share it freely."

The workflow is for Lena to enable the interactive capability in the Claude app and describe the brainstorming app. Claude writes the code, which she can then read and edit. Once satisfied, she can share the app with her team through a link.